# Worked example: one email address, two Claude accounts

Marta has two consumer Claude accounts associated with the same email address. She wants to keep one of them and close the other, a Max account that she has used for chats and for Claude Code.

Her first question is which guidance fits. Claude Code used with an account on a consumer plan such as Free, Pro or Max counts as consumer use, so the Settings > Account "Delete Account" procedure is the relevant one. Had she been dealing with Claude for Work or the Anthropic API, separate guidance for commercial products would have applied instead.

Next she considers what she would lose. The Max account holds saved chats about a woodworking project that she still consults. Deleting a consumer Claude account is permanent and ends access to saved chats, so she follows Anthropic's recommendation for anyone who wishes to keep their data: she exports it before the deletion.

Because Max is a paid plan, she also cancels the subscription in her Billing settings and waits for the current subscription period to run out.

One detail remains once the subscription has lapsed. Since several accounts share her email address, Marta needs to specify which accounts she wants deleted when she makes her request. She identifies the former Max account as the one to delete, and she leaves the other account out of the request.